Acceptance of a workflow run thread's result triggers cleanup in Claude Managed Agents (beta) sessions with async tools. When the server accepts the result, it also ends the thread's scripts and closes their calls. A client may still try to send a result for one of those closed calls. Once the server has archived the thread, that request can return 400.